Bruno is listing his research institute's publicly numbered internal networks so that Claude Code's `/login` will accept the cloud gateway there. His draft has six ranges, two of which overlap, plus a sample line he copied.

The managed-only setting `gatewayInternalNetworks` (Claude Code v2.1.268 or later) has firm limits. It is an array of strings with at most four IPv4 CIDR blocks, each from `/8` to `/32`. Blocks can't overlap one another, and none may overlap private space. The format is:

```json
{
  "gatewayInternalNetworks": ["203.0.113.0/24"]
}
```

That sample is a documentation range and has to be replaced. Claude Code refuses documentation ranges, the ranges that VPN and NAT64 clients use locally, and reserved space that no network is numbered from, such as multicast. Bruno trims his list to four non-overlapping blocks or fewer.